An Enterprise organization looking for a record of its members' Cowork sessions has coverage across three surfaces: Claude, Claude Desktop, and Claude Mobile. Cowork sessions via any of the three are captured in the Compliance API. The condition is a Claude Enterprise plan, in an organization that still presents Chat and Cowork as separate options.